A pharmacy chain's stock-reordering assistant calls Claude through the company's AWS account, and the cloud team wants its share of traffic tied to the AWS identity that made the calls.

The Usage and Cost Analytics API on Claude Platform (in beta) records this in the `actor` dimension, which says who each request is attributed to. An actor can be a user, a service account, or a federated cloud identity. That third kind is an AWS or Google Cloud principal, and it appears for organizations that access Claude through their cloud platform. The API key itself is the actor only when none of those identities is behind the request.

Query `GET /v1/organizations/analytics/usage` with `group_by[]=actor`, and send the `anthropic-beta: analytics-usage-cost-2026-08-24` and `anthropic-version` headers. On Claude Platform on AWS, these reporting requests use the platform's own credentials.